**Q: How do I turn page one of a PDF into a PNG with pypdfium2?**

The advanced reference for the pdf skill in the research agent of anthropics/claude-agent-sdk-demos does it this way with pypdfium2, a Python binding for Chromium's PDFium library:

```python
import pypdfium2 as pdfium
from PIL import Image

pdf = pdfium.PdfDocument("document.pdf")
page = pdf[0]  # First page
bitmap = page.render(
    scale=2.0,  # Higher resolution
    rotation=0  # No rotation
)
img = bitmap.to_pil()
img.save("page_1.png", "PNG")
```

`PdfDocument` loads the file, and index 0 selects the first page. `render` returns a bitmap, with `scale=2.0` giving higher resolution and `rotation=0` leaving the page unrotated. `to_pil()` converts that bitmap to a PIL Image, which is then saved as a PNG.